**`sandbox_violation_count` and `sandbox_enabled`**

`sandbox_violation_count` is an attribute of `claude_code.safety_event`, the OpenTelemetry event from Claude Code v2.1.307 through v2.1.311 that v2.1.312 and later don't send. It counts the distinct connections or requests from the call's command that the sandbox's network proxy refused, as a string from `"0"` to `"20"`. Refusals are counted for a sandboxed command that finished in the foreground. `sandbox_enabled` is `"true"` if sandboxing is on for the session and `"false"` otherwise:

```json
{
  "sandbox_violation_count": "0",
  "sandbox_enabled": "false"
}
```